**Silencing tools in a capture: the wrong edit and the right one**

To keep web search from firing while replaying Claude Fable 5.1 conversations, a developer might strip it from the captured requests. That spoils the test. Preserved thinking on the Claude API binds each thinking block to the system prompt, tool set and earlier messages, so all requests would then report `tool_set_changed`. The working method leaves every definition in place and alters a parameter outside the compared prefix, which blocks server-side and application tools alike. As `drop_block_probe.py` does wherever tools are declared, set `tool_choice` to `none`.